Crop and zoom tools let Claude Fable 5.1 work through a complex image in steps. On visual inputs such as dense charts, the model performs best when it can iteratively analyze the image, crop part of it, and visually verify what it sees. These tools are the recommended remedy when the model's answers about charts and dense images miss detail.